`IBatchCreateBOHelper` is the Level 4 helper that creates breakout rooms in bulk in the Zoom Windows Meeting SDK. It comes from `GetBatchCreateBOHelper()` on `IBOCreator`, the breakout room creator helper. The Zoom plugin's hierarchy guide in Anthropic's knowledge-work-plugins repository shows it used in a transaction pattern: begin, add each room by name, then commit. The commit call creates all the listed rooms at once.

```cpp
IBatchCreateBOHelper* batch = creator->GetBatchCreateBOHelper();
batch->CreateBOTransactionBegin();
batch->AddNewBoToList(L"Room 1");
batch->AddNewBoToList(L"Room 2");
batch->AddNewBoToList(L"Room 3");
batch->CreateBoTransactionCommit();  // Creates all 3 at once
```